**`iss`, `tenant`, `agent_id` and `sub`: how the four connect**

`iss`, `tenant`, `agent_id` and `sub` are related claims in a Claude Managed Agents workload authorization grant, a JWT offered in beta. `iss` ends in an opaque ID, `tenant` repeats that ID, and `sub` is built from `tenant` plus `agent_id`:

```json
{
  "iss": "https://identity.anthropic.com/issuers/iss_abcdefghijklmnopqrstuv",
  "tenant": "iss_abcdefghijklmnopqrstuv",
  "agent_id": "agent_011CYm1BLqPXpQRk5khsSXrs",
  "sub": "wimse://identity.anthropic.com/issuers/iss_abcdefghijklmnopqrstuv/agent/agent_011CYm1BLqPXpQRk5khsSXrs"
}
```

Anthropic sets all four.